**Q: WhatsApp on Inkbox: supported?**

Yes, on one condition. The Claude marketplace listing for the Inkbox plugin says that when WhatsApp is enabled for your Inkbox identity, the assistant can read WhatsApp conversations and reply to messages. Your Inkbox identity is the communication identity you choose when you connect the plugin, and everything in Inkbox runs against it. WhatsApp therefore depends on being enabled for that particular identity. The two WhatsApp abilities the listing names are reading conversations and replying to messages. WhatsApp also appears in the plugin's tagline, next to email, SMS and iMessage.